**What is my job when I define a custom tool?**

*If I describe my order lookup function to Claude, does Anthropic end up executing it?*

No. With a user-defined (custom) tool on Claude Platform, both the definition and the execution belong to you. First, you write the tool's schema and its description, which Claude uses when it decides whether to call the tool. Then your application runs every call:

1. Parse the `tool_use` block in Claude's response, which names the tool and its arguments.
2. Run your order lookup.
3. Format the outcome as a `tool_result` block and send it in the next request.
4. Handle any errors.

If you would rather not write that round trip by hand, the SDK's tool runner runs your tools and sends the results back automatically.